To work with one concrete type instead of the flattened struct that the Anthropic Go SDK uses for a response union, convert the value. Two routes exist. A method named after the target variant, in the form `.AsFooVariant()`, converts to that variant. Where the union offers it, `.AsAny()` allows a type assertion or type switch, as with the content blocks of a Claude message:

```go
for _, block := range message.Content {
	switch variant := block.AsAny().(type) {
	case anthropic.TextBlock:
		fmt.Println(variant.Text)
	}
}
```